A sense of "we want to be careful and do good" is what Adam Webster said he found at Anthropic, and he considered it super important when talking about education and children. He recalled feeling that the two missions were aligned from his first conversation with someone at the company. Anthropic's case study calls this ethical alignment crucial to its partnership with RileyBot, the K-12 learning assistant Webster designed on Claude.